**`Error: Exit code 1` from a search in PowerShell**

`Error: Exit code 1`, shown after a `grep` or `rg` search that matched nothing in Claude Code's preview PowerShell tool, doesn't mean the search failed, and no action is needed. It can appear when the search is part of a longer command. When `rg` exits with code 1, the first line below shows the error and the second doesn't:

```powershell
rg foo | Out-Null
rg foo
```

One exception matters: in a skill with `shell: powershell`, a command that shows this error counts as failed.